A dashboard-monitoring helper for a solar-panel installer, running on Claude Opus 5.5, fails on later turns even though nobody's code touches old messages. The first turn references a chart by a link whose image is regenerated hourly, tools come from an MCP server, and traffic passes through a company gateway.

All three are suspects. Claude Opus 5.5 has preserved thinking: the Claude API requires each replayed `thinking` block to match the earlier turns, system prompt and tool list that produced it, and indirect changes count as edits. The bytes behind a URL can change. An MCP tool list that isn't pinned can differ between requests. A proxy can alter what the app sent. When the API enforces the check, a mismatch returns a 400 error by default. The developer should check each path, keeping the linked content stable, pinning the tool list and confirming what the gateway changes.